**Reading the three outcomes of a revocation call (Python)**

An app using Sign in with Claude (a Beta Service, subject to change) can end a user's sign-in connection, the lasting link to that user's Claude account, by posting the newest refresh token, its client ID, and client authentication to the revocation endpoint.

```python
import os
from pathlib import Path

import httpx

assertion_file = Path(os.environ["CLIENT_ASSERTION_FILE"])

response = httpx.post(
    "https://auth.claude.com/v1/oauth/revoke",
    json={
        "token": os.environ["USER_REFRESH_TOKEN"],
        "client_id": "clid_01ABcDeFgHiJkLmNoPqRsTuV",
        "client_assertion_type": "urn:ietf:params:oauth:client-assertion-type:jwt-bearer",
        "client_assertion": assertion_file.read_text().strip(),
    },
    timeout=10,
)
if not response.is_success:
    try:
        error = response.json().get("error")
    except ValueError:
        error = None
    code = error if isinstance(error, str) else ""
    raise RuntimeError(f"Revoke failed: {response.status_code} {code}")

print(response.json()["revoked_connection_ids"])
```

**Outcome 1: a `RuntimeError`.** The response wasn't a success. The message carries just the HTTP status and an error code, so the response body never reaches the logs. The code is blank when the body isn't JSON (the `ValueError` branch) or when `error` isn't a string.

**Outcome 2: a list with an ID.** Output such as `['ocon_01HV9Z']` identifies the connection that ended. The unlink is permanent.

**Outcome 3: an empty list.** The request went through but unlinked nothing. The connection might have ended earlier, or the token might not meet the sign-in revocation rules. A success status alone therefore doesn't prove that this call unlinked the user.

When outcome 3 leaves doubt about whether the link is still active, two other routes remain: a developer unlinks by connection ID in the Claude Console, or the user unlinks the app on claude.ai. Those unlinks are just as irreversible as the one made through the endpoint.